An application that builds Console links for its Claude Managed Agents sessions will find the session ID in the create response but no workspace ID. That second value has to be supplied from elsewhere, either read off the Console URL bar or kept in configuration. It fills the `{workspace}` slot of the link. Hard-coding `default` there is correct only when the API key is from the organization's Default workspace.

```ts
// workspaceId is a config value
const url = `https://platform.claude.com/workspaces/${workspaceId}/agents/sessions/${session.id}`;
```